**Decision guide: which prompt additions does a long-running Claude Fable 5.1 agent need?**

Given a clear goal, Claude Fable 5.1 handles very long tasks with little coaching on method. The additions worth making concern finishing the work and remembering it.

**Is the workload complex and asynchronous?** If so, nudge the model not to end its turn before the job is done. Anthropic offers two system prompt blocks for this. The autonomy block stops the model from asking about requested work and has it perform the steps it has stated. The "Delivering work" block makes the user's request the scope of the deliverable. Use both.

**Is prompt length tight?** Keep only the autonomy block, which retains most of the benefit.

**Who compacts the conversation?** Compaction condenses a long history into a summary, and Claude Fable 5.1 responds well when told what that summary must keep.

| Where compaction runs | What you supply |
|---|---|
| Server side | No such instruction, because it already covers this |
| Client side | A summarization instruction of your own |

**What should a client-side instruction request?** Anthropic's version asks for a summary in `<summary></summary>` tags holding six things: problems and their handling; options raised, tried, or set aside, with reasons; exact statements of requests, decisions, preferences, and constraints; where things currently stand; items still open or promised; and hard-to-rebuild specifics such as names, numbers, dates, wording, and links, preserved exactly.

**What gives way when the summary grows long?** The six items stay complete even if that costs length, because a fresh context window must be able to continue without repeating work. Savings come from everything else, especially the model's own reasoning, which can be cut to its conclusions and outputs. The user's statements remain near their original wording.